Store managers at a bakery chain dispute their monthly share of Claude spending. The developer's script billed them the larger of two numbers, and the managers know that the company has a discount.

They have a point. In the beta Usage and Cost Analytics API report by claude.ai project and project tag (Claude Enterprise only), each row's `cost` object carries two figures in cents:

```json
"cost": {
  "currency": "USD",
  "amount": "86400.000000",
  "list_amount": "96000.000000",
  "requests": 3120
}
```

`list_amount` prices the usage at list prices. `amount` reflects discounts and is taken before any credits, and it is the figure meant for charging departments. Here the store owes $864.00, not $960.00. The developer switches the script to `amount` and warns the finance team that it might not match the invoice.